**Who can do it? A role guide for loosening or turning off Claude Approvals**

Claude Approvals adds a check to GitHub pull requests that reports who has to approve them. Rules come from a repository's policy file and, where one exists, from an organization policy held in a config repository. Use this guide to find who can make a given change, or to see whose access to review.

| Change | Who can make it |
| :- | :- |
| Switch to a different config repository | An Owner role in the Claude organization |
| Turn off the organization policy | An Owner role in the Claude organization, or a Claude Ship admin |
| Turn off Approvals | A Claude Ship admin, or an Owner role in the Claude organization |
| Set the organization's rules | Anyone who can create a `claude-config` repository in the GitHub organization, or push to the config repository's default branch |
| Bypass a repository's rules with `nested: bypass` | The same people who can set the organization's rules |
| Stop requiring the check in a repository's own branch rules | A GitHub repository admin |
| Merge one pull request past the check | Anyone who can bypass every rule that requires the check |

An Owner can turn off Approvals at three scopes: for a GitHub organization, for a repository whose **Edit** dialog shows **Claude Approvals**, or for the whole Claude organization.

The table mixes two kinds of access. The first three rows belong to the Owner role in the Claude organization and to Claude Ship admins, while the last four follow from GitHub permissions. A review that covers only GitHub access misses the people who can turn the organization policy or Approvals off.